# Worked Example: Which Hosts Receive a Vault Credential's Secret?

An engineer wants to know which outbound requests an environment variable credential applies to. The Anthropic Terraform provider, a public beta, can answer this through its `anthropic_beta_vault_credential` data source. The lookup needs both required String arguments: `credential_id`, which uniquely identifies the credential, and `vault_id`, which identifies the vault holding it.

```hcl
data "anthropic_beta_vault_credential" "api" {
  credential_id = var.credential_id
  vault_id      = var.vault_id
}

output "hosts" {
  value = data.anthropic_beta_vault_credential.api.auth.environment_variable.networking.limited.allowed_hosts
}
```

The path runs through `auth.environment_variable`, which exposes `secret_name` (the environment variable's name), `injection_location` (where in the outbound request the secret value is substituted) and `networking` (the outbound hosts it is substituted on). Under `networking` are `unrestricted`, with no fields, and `limited`. This example assumes a credential with `limited` networking, whose `allowed_hosts` List of String gives the destination hosts of the requests that the secret is substituted into.

Suppose the output is `["*.example.com"]`. An entry of this form matches any subdomain of `example.com` but leaves out `example.com` itself:

| Request host | Matches `*.example.com`? | Reason |
|---|---|---|
| `api.example.com` | Yes | It is a subdomain of `example.com`. |
| `files.example.com` | Yes | It is also a subdomain. |
| `example.com` | No | The wildcard excludes the bare domain. |

Now suppose the output is `["api.example.com"]`. An entry without a wildcard matches the request host exactly, so `api.example.com` matches while `files.example.com` and `example.com` do not.

A list covering both the bare domain and its subdomains contains two entries: `["example.com", "*.example.com"]`.